**Design note: representing attestation actions in OCSF**

In Anthropic's Compliance API, the Security posture activity `org_security_control_attestation_updated` has an `action` field that says what happened to an organization's attestation for a security control. Our mapper converts it to the Open Cybersecurity Schema Framework (OCSF) 1.6.0, class `3004` (Entity Management).

**A lookup with a fallback.** Five actions have assigned values, and anything else becomes `99` (Other), with the raw value placed in `activity_name`.

```python
ACTIVITY_IDS = {
    "attested": 1,   # Create
    "changed": 3,    # Update
    "renewed": 3,    # Update
    "cleared": 4,    # Delete
    "lapsed": 11,    # Deactivate
}

def classify(action):
    activity_id = ACTIVITY_IDS.get(action, 99)
    fields = {
        "class_uid": 3004,
        "activity_id": activity_id,
        "type_uid": 3004 * 100 + activity_id,
        "unmapped": {"action": action},
    }
    if activity_id == 99:
        fields["activity_name"] = action
    return fields
```

**A computed `type_uid`.** The Python code applies the rule `class_uid * 100 + activity_id`, which yields `300401`, `300403`, `300404`, `300411` and, for the fallback, `300499`.

**The original action is retained.** Since `changed` and `renewed` share one `activity_id`, a query on `300403` returns both. An unaltered copy in `unmapped.action` tells them apart.

**No verdicts.** The activity's `status` field never feeds `status_id` or a pass or fail flag. It records what a person stated about a control, and no check produced it.

**Fixed provenance.** Alongside these fields, each event carries the same three constants: `1.6.0` in `metadata.version`, `Anthropic` in `metadata.product.vendor_name`, and `Compliance API` in `metadata.product.name`.